Design systems in Claude are in beta on five plans: Pro, Max, Ultra, Team and Enterprise. They aren't available on the Free plan. A design system is a company's design decisions written down once for people and software to reuse, and Claude draws on it so that decks, designs and prototypes can start from the brand's colors, type and components.